**The `spawn-runner` hook's policy check after default-deny**

The policy check in a `spawn-runner` hook exits with a retryable status when a NetworkPolicy for Claude Code self-hosted runners is missing. Once you apply `claude-runner-default-deny` for the self-hosted Agent Proxy (public beta), add that name after the existing policy name:

```bash
timeout 10 kubectl -n claude-runners get networkpolicy claude-runner-egress claude-runner-default-deny >/dev/null || { echo 'egress policy check failed or timed out' >&2; exit 1; }
```

Then check that no other policy allows these pods more, including your network plugin's own and cluster-wide policies. The step applies only in Kubernetes.